**Four situations that call for generated headers**

A token may be short-lived and need refreshing. It may carry an HMAC signature. Authentication may be time-based, or the tenant or workspace may be chosen dynamically. For these four cases, plugin-dev's guide to MCP (Model Context Protocol) authentication, found in the mcp-integration skill of the anthropics/claude-plugins-official repository, has a Claude Code plugin generate its headers with a script. The technique is called dynamic headers, and the configuration key that names the script is `headersHelper`.

```json
"headersHelper": "${CLAUDE_PLUGIN_ROOT}/scripts/get-headers.sh"
```